In some states an auto-renewal statute can override what a private contract says, and California, New York and EU rules differ materially from one another. This makes auto-renewal notice requirements, caps on price escalation, data-portability mandates and rules on subprocessors sensitive to jurisdiction. The warning comes from saas-msa-review, the SaaS subscription review skill in the commercial-legal plugin of Anthropic's claude-for-legal repository.